SEP-1850, the Model Context Protocol (MCP) process proposal created on 2025-11-20, stores SEPs (MCP proposals) as files, following the example of PEPs (Python Enhancement Proposals) and other standards bodies. Its rationale lists five benefits: built-in version control through Git, standard code review workflows, a clear history of every change, support for multiple contributors, and natural integration with the specification repository. The proposal has Final status and is preserved as a record of the accepted design.